At least 5 statistics must be present before Claude delivers a comparable company analysis: the maximum, the 75th percentile, the median, the 25th percentile and the minimum. Three of the five are the median and the quartiles on either side of it, which are said to reveal more than the average. The requirement and that claim both belong to comps-analysis, a skill in the market-researcher plugin of Anthropic's financial-services repository, which writes the list as "Max, 75th, Med, 25th, Min".